Before bothering an administrator for fresh tokens, a developer at a property-management company wants to know whether the request is necessary. The install linking Claude to the maintenance-ticket system has a wrong identifier, which has just been edited.

When correcting the stored values of a Claude Enterprise MCP tunnel, the credentials stage can be skipped in two cases. The first is that only the domain was wrong. The second is that all three of these hold:

- The correct tunnel's page lists this install's connect token.
- The same page shows the install's certificate authority (CA) fingerprint, and it isn't revoked.
- Setup has never passed using a setup token from another tunnel.

Because the ID was wrong here, the developer checks the three conditions with an Owner. If all are met, the next stage is deploying the correct value. If any fails, credentials for the correct tunnel come first.